"The Claude Tag guide for startups," published by Anthropic on November 13, 2026 and written by Michael Segner and Jacqueline Wibowo, includes an example setup for self-serve data with Claude Tag, the product that lets teams tag Claude in Slack. The channels are #data-requests, #ask-revops and #metric-definitions. The connectors are dbt, GitHub, Metabase, BigQuery, Snowflake, Databricks and Notion. For threads and routines, the guide suggests one question per thread, a weekly pre-standup readout, launch and experiment readouts, pipeline failure triage and new question triage.